A technical writer has notes from early September 2026 about a standards group working on file-like content for AI agents. A colleague says the group also covers search and error types, which her notes never mention, and she needs to know who is right.

Her notes predate two revisions to the charter of the Model Context Protocol (MCP) Filesystems Working Group. Its history has three entries:

- On 2026-08-24, the initial charter was recorded.
- On 2026-09-10, the scope was broadened to filesystem semantics.
- On 2026-10-27, search, bulk reads and typed errors were added to the resource scope.

Her colleague is describing the October version. Server-side search, reading several URIs in one request, and typed errors such as not found or permission denied entered the group's scope for MCP Resources with that change.